**Reusing existing prompts on a model strong at coding and agentic work**

A team holding a set of working Claude Sonnet 4.6 prompts can run them unchanged on a newer model and expect good performance from the start. That newer model is especially strong at two kinds of work: coding and agentic tasks. The Anthropic model that combines this prompt carryover with those two strengths is Claude Sonnet 5.